**Q: In Presien's system, is Claude the thing watching the camera feed on the excavator?**

A: No. Presien's own computer vision models run on the machines and generate a continuous stream of detection events. Examples include a worker in a blind spot, an excavator operating too close to a boundary, or a vehicle moving without a spotter. Those events flow to the cloud, where Presien's vision-language model processes them. They are stored alongside machine telemetry, company safety policies and government regulations. Claude comes in after that, connecting to the stored data through MCP servers as part of Presien's /loop platform for construction and mining sites.